**Looking back at earlier versions of a Managed Agents agent**

After you edit an agent in Claude Managed Agents, for example by changing its system prompt, the earlier definitions do not disappear. Updates create new versions, and all the past ones can still be queried. To see that history from the Anthropic Python SDK, supply the agent's ID as `agent_id` and read the `.data` attribute of what comes back. The method to call is `client.beta.agents.versions.list`, found in the SDK's `beta` namespace.

```python
from anthropic import Anthropic

client = Anthropic()

# agent is an agent object created or retrieved earlier
history = client.beta.agents.versions.list(agent_id=agent.id)
print(len(history.data))
```